**Claude for Excel and Claude for Word add-ins as prerequisites**

Claude for Excel and Claude for Word are add-ins, and the credit memo workflow with Claude requires both to be installed. Claude for Excel is where the spread, meaning the underwriting workbook, gets updated and the covenants get run. Claude for Word is where the memo template is opened and the credit memo is drafted. The earlier conversation with Claude covers ratio analysis and the policy check, so the two add-ins handle the stages that follow it.